**Any problem with putting my API key where the agent's tools can read it? Async tools are on.**

Yes. In Claude Managed Agents with async tools, a script the agent runs can confirm its own tool call if it holds a Developer API key or a Claude API access token. The call would then be allowed without your decision, so don't give the agent either credential.

Self-hosted workers have a second route to the same result: the worker's AWS or Google Cloud credentials also let a script confirm its own call. Run tool calls in a place where they can't reach those credentials, and where they can't reach the cloud metadata server either.